**Docfarm: An Introduction**

Docfarm is a plugin listed in the Claude marketplace at claude.com/marketplace/plugins/docfarm. Its stated purpose is to host, share, track and collaborate on anything built with AI, and its slogan divides the work between two products: "Create with Claude, share with Docfarm."

In that arrangement, Claude produces the content and Docfarm handles distribution. A user builds a web page, a set of slides, a proposal or a dashboard with Claude, and according to the marketplace listing Docfarm converts it into a secure, trackable link. Users can also tell Claude to generate a document straight into a permanent, shareable URL.

A Docfarm link is not tied to one layout. It can be presented in four ways: as slides, as a self-reading deck, as an A4 layout, or as a web portal. The listing says the format automatically matches the way the viewer prefers to consume the content.

The listing also places Docfarm among other products. It names four, DocSend, Gamma, Lovable and v0, and presents Docfarm as an alternative to them, built for remote and distributed global workflows. That comparison is the listing's own positioning of the product.